Where a tunnel's token works depends on what kind of token it is. In Claude Enterprise, a research preview MCP tunnel's token isn't limited by the organization's list of allowed addresses, while a connect token is. A team whose research preview install ran without an entry will need one once an install uses a connect token. The setting to check before migrating is the organization's IP allowlist.